**Why Claude shows "Unverified" on a connector**

Seeing **Unverified** on a connector while its MCP App is open in Claude relates to how that connector was added. Claude can apply this mark to a connector that the user added personally and that has had no review from Anthropic. The label for that kind of connector is Custom, which sets it apart from the Verified and Community connectors listed in the Connectors Directory.